"It deletes two lines and adds none, so why a 403?" The question comes from a developer at a ferry operator who shortened the repository list that Claude uses in Slack. Her Claude organization has zero data retention.

The list belongs to a Claude Tag Bundle, which holds instructions, repositories, plugins, credentials, and domain entries. In the Claude Tag API (beta, Claude Enterprise organizations only), two kinds of restricted organization can be refused even when a replacement of repositories or plugins only removes entries. An organization with a restricted compliance configuration, such as zero data retention, gets `403` `compliance_configuration_restricted`, as it does for every `POST`. An organization that uses a customer-managed encryption key (CMEK) can get `403` as well. Trimming the list differently won't help in her case. Her Anthropic account team can tell her what the organization can change.